Oluwaseun, a DevOps engineer, has a skill for writing incident summaries. It loads when he asks for a summary and nothing else. Real requests look different: "pull last night's logs, find the failing service, write up what happened and draft a ticket." He has never checked whether the skill gets noticed inside a request like that.

His test set for Agent Skills should cover both shapes. Among the should-trigger queries, which are prompts labeled as ones where the skill ought to load, single-step tasks belong next to multi-step workflows. The longer ones show whether the agent can work out that the skill is relevant when its task is buried within a bigger chain of steps. Oluwaseun can keep his short prompt and add several chained requests in which the write-up appears as only one step.